# Design Note: Team Cost Views on the Legacy Claude Enterprise Report

**Context.** An internal dashboard shows cost per team and per type of Slack activity. It reads the Claude API endpoint `GET /v1/organizations/analytics/cost_report`, which is open to Claude Enterprise organizations with a `read:analytics` key. Because this report is legacy, any integration built from scratch should use `GET /v1/organizations/analytics/cost` from the Usage and Cost Analytics API.

**Teams are RBAC groups.** The `rbac_group_ids[]` filter restricts results to usage attributed to the listed groups, identified either by tagged ID (`rbac_group_...`) or by bare UUID. Membership is evaluated for the UTC day on which the usage happened, and a row qualifies if the user was in any one of the listed groups that day. A person who changes teams mid-month thus matches the old group for earlier days and the new group for later ones. Usage lacking group attribution never passes the filter, so the organization total comes from an unfiltered request.

**Slack activity uses spend categories.** Claude Tag, meaning Claude in Slack, classifies spend as `dm`, `engaged`, `monitoring`, `proactive` or `scheduled`. The overview panel sends `group_by[]=claude_tag_category`. Drill-down panels send `claude_tag_categories[]`, which excludes all usage that has no category.

```
GET /v1/organizations/analytics/cost_report?starting_at=2026-03-01T00:00:00Z&claude_tag_categories[]=proactive&limit=31
```

**Constraints to respect.**

- Grouping by `claude_tag_user_id` cannot be combined with `group_by[]=rbac_group_id` or the `rbac_group_ids[]` filter.
- `rbac_group_ids[]`, like every array parameter here, accepts no more than 100 items.
- `group_by[]=rbac_group_id` returns at most the top 100 groups per time bucket, with no remainder row, so the view is incomplete beyond 100 groups.